Editing a Slack channel's default model, **GitHub repositories**, or **Access bundles** from the Claude Tag Configure page requires cards that appear only for certain people. The model card is on the **General** tab, and the other two are on **Tools and access**. On the Enterprise plan, either an Owner or a Claude Tag admin whose role also has **Identity & Access** set to **Can manage** grants these cards by naming someone a channel manager for that channel.